`downloadClip` is the operation ID of the Zoom Clips API endpoint that downloads a clip. It is the only operation under the Download tag in the Clips reference of the partner-built Zoom plugin for Claude. The call uses the GET method, and the `{clipId}` placeholder in the path identifies which clip to download:

```
GET /clips/{clipId}/download
```